**First time running a Claude Cookbook notebook here. What do I install and set up for the one that gives Claude a zoom tool?**

"Giving Claude a zoom tool for reading fine image detail" is a Python notebook that builds a tool for cropping and magnifying image regions. Start by installing three packages, the Anthropic Python SDK, Pillow and Matplotlib:

```
%pip install -q anthropic pillow matplotlib
```

You may need to restart the kernel to use updated packages. Then import the client and the image library, create the client and choose the model:

```python
from anthropic import Anthropic
from PIL import Image as PILImage

client = Anthropic()
MODEL = "claude-fable-5"
```

The `PILImage` alias keeps Pillow's `Image` distinct from the `Image` that the notebook also imports from `IPython.display`.